**Add to workspace**, on the Claude Console's Members page at `platform.claude.com/settings/members`, puts an organization member into a Claude Platform workspace. After clicking it, make three selections: the workspace, the organization member to add, and the workspace role that the member will hold there, such as Workspace Developer. A second click on **Add to workspace** confirms the addition.